**Worked example: why a tunneled request carries a `betas` value**

A developer has a test server named `echo` behind an MCP tunnel, the Claude Platform research preview feature that connects a workspace to private Model Context Protocol (MCP) servers. She wants Claude Opus 5.6 to call its hello tool through the Messages API, using the Python SDK.

```python
import anthropic

client = anthropic.Anthropic()

response = client.beta.messages.create(
    model="claude-opus-5-6",
    max_tokens=1000,
    messages=[{"role": "user", "content": "Use the hello tool to greet tunnel."}],
    mcp_servers=[
        {
            "type": "url",
            "url": "https://echo.YOUR_TUNNEL_DOMAIN_HERE/mcp",
            "name": "echo",
        }
    ],
    tools=[{"type": "mcp_toolset", "mcp_server_name": "echo"}],
    betas=["mcp-client-2025-11-20"],
)

print(response)
```

**Step 1: understand the header.** A beta header opens up experimental features and new model capabilities that are not yet part of the standard Claude API. In this request, the beta is named in `betas`.

**Step 2: pick an accepted value.** Reaching a tunneled server from the Messages API requires one of three headers. The example sends `mcp-client-2025-11-20`, and `mcp-client-2026-09-15` or `mcp-client-2026-11-21` would also satisfy the requirement. The value `mcp-tunnels-2026-06-22` is not among them: it is a separate beta that belongs to the Tunnels API.

**Step 3: check what is specific to the tunnel.** Only the `url` is. The rest of the body and the header follow the standard MCP connector format. The request must be made in the workspace where the tunnel was created.

**Step 4: note the data handling status.** MCP tunnels are not eligible for zero data retention (ZDR); the feature is a research preview. To see where the data-flow boundary lies and which subprocessor is involved, read "Security model" on the MCP tunnels on Claude Platform page. Cloudflare, which provides the outbound transport, acts as a subprocessor for this preview.